A podcast hosting company tracks security sign-offs for its Claude organization with a small state machine. After a sign-off ends automatically, the code waits for a "first time" event to mark it active again. A colleague saves the same value, and the tracker still shows it as ended.

The bug lies in the expected `action`. In the Compliance API's Activity Feed, `org_security_control_attestation_updated` activities record changes to attestations, the values saved for controls on the Security posture page. `lapsed` means an attestation ended automatically. A save with the same value afterwards is recorded as `renewed`, not `attested`, so the tracker must accept `renewed` as the return.

Comparing values will not reveal either step. On both `renewed` and `lapsed` activities, `status` equals `previous_status`, as in this excerpt:

```json
{
  "action": "lapsed",
  "status": "completed",
  "previous_status": "completed"
}
```

The state machine has to read `action` to tell the two apart.